Claude Tag, the product that brings Claude into Slack threads, produced a two-page draft in about two minutes when Hema Thanki of Anthropic's product marketing team wrote: "@Claude, go through this Slack thread and come up with a one pager that [the requester] is asking for." As Anthropic reported on August 28, 2026, the draft covered what the feature does in plain terms, the business case for it, what implementation involves, and an appendix with more detailed information.